**Q: One of our pull requests never got classified, and I can't tell why. Does the LaunchDarkly plugin for Claude have anything for that?**

It does: the Release Autopilot skill. In the LaunchDarkly plugin, Release Autopilot explains why a pull request wasn't classified, which is the situation you're describing. The same skill is also the one that turns on GitHub auto-flagging and auto-releasing. The plugin's marketplace listing describes Release Autopilot together with CodeControl, the plugin's skills for feature flags and releases, so setup and troubleshooting for that GitHub automation are both handled through Claude with this one skill.